# How to update Claude Desktop's allowed hosts when Git moves to HTTPS

This procedure is for administrators of Claude for Government or Claude Desktop on third-party (3P). Git over SSH will stop working with Azure DevOps and AWS CodeCommit in Claude Desktop chats and tasks, as part of a security change affecting older servers. Finish the work by January 4, 2027.

**1. Open your list of allowed hosts.** Its name and location depend on the deployment:

| Deployment | Where the list is |
|---|---|
| Claude for Government | Admin portal, **Settings > Config > Sessions and access > Allowed network hosts** |
| 3P | `allowedEgressHosts` in your configuration, or its earlier name `coworkEgressAllowedHosts` |
| 3P with the Enterprise Admin Console | **Organization settings > Desktop 3P > Capabilities > Allowed egress hosts** |

In Claude for Government, **Allowed network hosts** can differ by organization and directory group.

**2. Look for the Azure DevOps SSH host.** If the list allows it, also allow the host that appears in the repository's `https://` URL. Examples are `dev.azure.com` and `your-org.visualstudio.com`. Read the host from the URL that your users' repositories actually have.

**3. On 3P, look for entries ending in `:22`.** When an entry for Azure DevOps or for AWS CodeCommit has that ending, allow the service's HTTPS host on port 443. This step is specific to 3P.

**4. Tell the users of either service what to change.** Each of them sets up HTTPS credentials for the service and switches every clone's remote to the repository's `https://` URL.